Each `cache_control` breakpoint you send on a Claude message thread is fixed in place for the rest of that thread; later requests can neither move nor remove it. Message threads (beta, header `message-threads-2026-08-12`) are append-only conversations stored by the Messages API. The chance to tidy up comes with a replay, when you send your full copy of the conversation in a new create request. If you put breakpoints on message blocks yourself, take them off the earlier messages at that point and keep one on the last block.